# Questions and answers: `rm` prompts that remain on a mounted drive

These answers assume a Claude Code session started with `CLAUDE_CODE_DISABLE_MOUNTED_DRIVE_RM_PROMPT=1`, which turns off the mounted drive prompt on macOS, Linux, and WSL. They also assume Manual mode (config value `default`) and an allow rule for `rm`.

**I work in `/Volumes/USB/project`. Why does `rm -rf /Volumes/USB/other` ask for approval?**
That target is outside your working directories. Add a directory containing it to the session and the prompt stops.

**Why does `rm -rf build/*` ask?**
A `*` in the target still triggers a prompt. You have two ways forward: approve the prompt so the command runs, or have Claude name every target without a `*`.

**Can Claude remove my working directory, or `/mnt`, silently?**
No. Both stay critical paths, whose removal Claude Code treats as dangerous, so `rm -rf` on either one prompts. Approving lets the `rm` run.

**How do I know the variable took effect?**
The remaining prompts don't carry the reason `Dangerous rm operation on mounted drive path`.

**Would a different permission mode treat the critical-path case differently?**
Some would. `acceptEdits` asks for approval by default, just as Manual mode does, whereas `dontAsk` denies the removal. `plan` mode asks you too, unless the auto mode classifier is reviewing commands during planning and no bypass permissions are available, in which case Claude Code handles the removal as `auto` mode would.